**Adverse Event Reporting in the clinical-trial-protocol Template**

Anthropic's anthropics/healthcare repository on GitHub contains a skill called clinical-trial-protocol, and among its assets is an NIH/FDA protocol template, `FDA-Clinical-Protocol-Template.md`. Two consecutive parts of the template cover safety reporting: Section 8.3.5, Adverse Event Reporting, and Section 8.3.6, Serious Adverse Event Reporting. Both are written around the duties of investigators. The template cautions that sponsors carry additional responsibilities under regulations, that it does not describe them, and that they should be incorporated into the relevant standard operating procedures (SOPs).

For adverse events (AEs), the protocol describes the reporting procedures, including timeframes. The timeframe has regulatory weight. The template quotes 21 CFR 312.64(b): "The investigator must record nonserious adverse events and report them to the sponsor according to the timetable for reporting specified in the protocol". The schedule for nonserious events is therefore the one that the protocol sets.

Operational detail belongs in a manual of procedures (MOP) or an SOP. That document should give a description and a flow chart of when events go to regulatory groups and to oversight groups, such as a Data and Safety Monitoring Board (DSMB), a safety monitoring committee or an independent safety monitor. It should also say which study staff complete and sign off on the reports and who receives notification. The template gives the same instruction for serious adverse events (SAEs).

Section 8.3.5 also deals with disease-related events (DREs), which are events common in the study population, for example expected ones. Where applicable, writers list the DREs that will not be reported through the standard process and describe how those events will be recorded and monitored.